Suppose a set of Claude requests is prepared in the evening and the output isn't needed until the following night. That slack is worth money, since accepting results within 24 hours halves the price and leaves quality as it was. The Claude feature offering this exchange is the Batch API, which saves 50%. A job that needs its answer sooner than the 24-hour window guarantees falls outside what it suits.